A fast tool call doesn't have to queue behind a test run that takes minutes. If Claude calls a quick tool while `run_tests` is in progress, the application replies immediately with the final result. The `run_tests` call itself was answered immediately too, with `status: "running"`, when its work started. Any delayed outcome that has become ready travels in the message that carries the new answers. This is how an async tool loop on the Claude Messages API treats tool calls.